**Adding SDKs and integrating other tools with Claude's help**

A team may need to integrate its data warehouse, CRM or other tools with Customer.io, or to put the Customer.io SDKs into its own apps. Both jobs appear among the things users can do once Claude is connected to Customer.io, according to a Claude marketplace listing. That listing belongs to the Customer.io plugin.